Before adding the `anthropic` crate to an older project, check which Rust version the project builds with, because the library has a lower bound. Someone copying Anthropic's published Rust samples for the Claude API should also know that they are written for the latest stable Rust release. The lower bound for the Anthropic Rust SDK (beta) itself is Rust 1.94.1, so that version or a later one is required.